Nothing happens for a full minute after Camille sends her first prompt to Claude Code on Amazon Bedrock. Then the request fails with this message:

```
AWS default-chain credential resolve timed out
```

Her AWS profile calls a home-made `credential_process` helper, a script that asks for a passphrase.

Claude Code resolves the AWS default credential provider chain to fill its in-memory credential cache, and that resolve times out after 60 seconds. When any step in the chain stalls, the request fails with the error above. A `credential_process` helper waiting for input it can't receive is one such stall, so the passphrase prompt is the first thing for Camille to examine.

A different case is an interactive sign-in that legitimately takes longer than a minute. For that, `CLAUDE_CODE_AWS_CHAIN_RESOLVE_TIMEOUT_MS` raises the limit, in milliseconds.